A system prompt template that inserts the current time, the working directory, a version string, flags, an account line, or the contents of memory or instruction files yields different text from one request to the next. On Claude API models that run the preserved-thinking prefix check, such as Claude Fable 5.1, earlier `thinking` blocks then fail verification. Keeping the first rendering's bytes with the conversation and resending them avoids this; session facts belong in the first turn, and later changes in appended `role: "system"` messages. The diagnosis header labels this break `system_rerendered`, with kind `system_changed`.